An administrator who hosts plugins on a private git server or HTTPS host doesn't need an `allowedEgressHosts` entry for that host in Claude Desktop on 3P, although devices must be able to reach it. The plugin catalog, `marketplace.json`, is fetched by the host operating system rather than from inside the sandbox VM. The marketplace credential stays out of the VM and out of the model's view, and it is used for nothing except the fetch. These rules cover the marketplaces listed in `allowedPluginMarketplaces`.